Bilal turned on metadata-document support in his authorization server so that Claude would stop registering itself, yet his logs still show registration requests whenever someone connects to his remote MCP server.

Claude normally selects a Client ID Metadata Document (CIMD) only when the authorization server metadata advertises two values together. If one is missing, it falls back to Dynamic Client Registration (DCR), which explains those requests. Bilal's metadata needs both:

```json
{
  "client_id_metadata_document_supported": true,
  "token_endpoint_auth_methods_supported": ["none"]
}
```

He had set only the first. The `"none"` entry is required because, in this case, Claude's CIMD client authenticates at the token endpoint as a public client. One exception exists: when the metadata lists `private_key_jwt`, Claude can present a second document and sign a client assertion, on Enterprise Managed Auth exchanges even without `"none"`, and on other sign-ins only for some servers.